Coaches on a chess-training site like to reread a student's old analysis conversations. Assuming that the platform discards them after a while, the developer is planning a nightly job to copy every conversation before it vanishes.

Claude Managed Agents (beta) doesn't expire them that way. A session, which is an agent instance within an environment, is a stateful resource that maintains conversation history, and its transcript persists until you delete it. A coach's view can read the stored events through the Python SDK:

```python
for event in client.beta.sessions.events.list(session.id):
    print(event.type)
```

The same property means that removal is up to the developer: transcripts the site no longer wants remain until they are deleted. Managed Agents is not eligible for zero data retention (ZDR). The one exception is self-hosted Managed Agents under Legacy ZDR.